**Surely some API response labels which schema version an Access Transparency leaf was written with?**

There is no such label. Neither the Compliance API's Activity Feed nor the proof endpoints of Anthropic's transparency log (beta) report a leaf's version. It shows up only in the leaf's own bytes, as the first byte of the entry, which you can read in an entry bundle from `GET /v1/compliance/transparency_log/tile/entries/{index}`.

Checking a served event doesn't require knowing it. Rebuild the entry under each eligible version, meaning each version whose fields include every optional field the event has as a string, or all versions when it has none. Hash each entry and accept the event if its inclusion proof matches any one of those hashes.